The `doctor` output of a Claude Enterprise MCP tunnel client shows whether the client uses your network's forward proxy. The check passes when both `relay.anthropic.com` hostnames meet two conditions: a `path` line names the forward proxy, and an `auth` line begins with `OK`. Expect `SKIP` at the start of the `path` lines, since the connection is tested by the `auth` check.